Letting a page load Zoom Meeting SDK Web resources that the browser refuses can be done through headers or through an init option. With headers, a Content-Security-Policy permits Zoom scripts and `blob:` in `script-src`, and Zoom HTTPS and `wss://` endpoints in `connect-src`. With the option, `ZoomMtg.init()` receives `helper: './helper.html'`. The Zoom plugin's common-issues guide in anthropics/knowledge-work-plugins presents these as the two fixes for the error "Blocked by CORS policy".

```
Content-Security-Policy: 
  script-src 'self' 'unsafe-inline' 'unsafe-eval' https://zoom.us *.zoom.us blob:;
  connect-src 'self' https://zoom.us https://*.zoom.us wss://*.zoom.us;
```